An engineering director keeps a shared sheet where developers are supposed to note when they turn on workflows for their cloud coding sessions with Claude. Half the team forgets, and the sheet is useless for tracking adoption.

The Compliance API activity feed already logs these changes. Calling `GET /v1/compliance/activities` returns `claude_user_settings_updated` activities, and a `ClaudeCodeWorkflowsEnabled` object in the `updates` array means the Claude Code Workflows setting for cloud sessions was changed for the user. The setting `claude_code_workflows_enabled` is among those whose changes are recorded.

To replace the sheet, the director's script filters with the `activity_types[]` query parameter and scans each `updates` array for that object:

```
GET /v1/compliance/activities?activity_types[]=claude_user_settings_updated
```

A page can hold fewer than `limit` activities while `has_more` is `true`, so the script keeps paging until `has_more` is `false`.